Trust determines how much of an existing eval `/claude-api build-eval` carries forward for a Claude-powered app. Full reuse requires agreement from two sides: the audit of cases, runner and grader, and the app's owner. With both satisfied, the eval becomes the starting point and its grading is reused. Partial trust, where the inputs are sound but the grading is not, means keeping the inputs and rebuilding the grading. An eval that is not trusted is treated as one source of inputs among several.